**Team memo: large outputs from Claude across our SDK languages**

Our services call the Claude API from several languages, and the same large `max_tokens` behaves differently in each. Three separate limits are involved.

**The SDK check.** This applies only to calls made without streaming, and the API itself doesn't impose it.

| Client | Behavior when `max_tokens` exceeds 21,333 |
| --- | --- |
| Python | Raises `ValueError` |
| TypeScript | Raises `AnthropicError` |
| Ruby | Raises `ArgumentError` |
| Go (`MaxTokens`), Rust | An error |
| C#, Java, PHP, CLI | No refusal for the models listed in Claude models; the request runs until its timeout |

A Java call that is accepted can therefore still time out.

**The time limit.** Thinking, the reasoning Claude does before answering, lengthens response times. Past roughly 32,000 tokens of thinking, a request can run into timeouts and connection limits. Send that work through batch processing.

**The model's maximum.** Claude Opus 4.5 and Claude Haiku 4.5 stop at 64K output tokens. The maximum is 128K on Fable 5.2, 5.1 and 5; Mythos 5.2, 5.1, 5 and Preview; Opus 5.6, 5.5, 5, 4.8, 4.7 and 4.6; Sonnet 5.6, 5.5, 5 and 4.6; and Haiku 5.5.

In batches, the extended output beta lifts the ceiling to 300K on Opus 5.5, 5, 4.8, 4.7 and 4.6, Sonnet 5.5, 5 and 4.6, and Haiku 5.5. Opus 5.6, Sonnet 5.6, Mythos Preview, Opus 4.5 and Haiku 4.5 can't use it, so a newer model number is no guarantee of the higher ceiling.